A quiet interval in the feed is weak evidence of a gap. In Anthropic's Compliance API, Activity Feed completeness rests on the traversal itself and on the overlap or reconciliation pass that goes with window polling (periodic reads of time-bounded windows), and activity volume is no substitute. View events show why: each app's way of loading data shapes them, so they can be absent while chat messages exist. Those events are the `claude_*_viewed` types, including `claude_chat_viewed`.